**Telling a connection problem from other auto mode classifier failures**

Your own connection is the thing to check when Claude Code's auto mode repeatedly reports `(timed out)` or `(connection failed)`. The other labels you may see are `(rate-limited)`, `(overloaded)` and `(server error)`. All five are failure categories for the model that classifies actions, and each appears in parentheses right after the words `temporarily unavailable`. A label is present only when Claude Code can work out the category. Versions before v2.1.229 showed none, and their message read `Wait briefly and then try this action again`.